**How to start on isolation and observability for AI agents**

These steps follow Anthropic's guide "Zero Trust for AI agents". Its Foundation tier is the minimum viable security for smaller deployments or initial implementations, and its Enterprise tier is the next level up.

1. **Isolate workloads by identity.** Give every agent workload a cryptographic identity, and configure services to accept connections only from explicitly named callers. Block east-west traffic (traffic between internal workloads) that is not needed. Keep network segmentation as a backstop and do not treat it as the primary boundary.

2. **Check for untrusted input.** Sandboxing is listed at the Enterprise tier, but the guide says to consider it mandatory rather than aspirational for any agent that processes web content, documents or other untrusted input. It limits what a compromised agent can reach even inside its own identity boundary.

3. **Log agent actions.** Record every tool invocation, data access and external communication with a timestamp. Include the agent's identity, the details of the action and the request context. Retain the logs according to regulatory requirements.

4. **Tie actions to requests.** Generate a unique ID for each user request, carry it through all the agent actions that result, and make logs filterable by request chain. The Enterprise step beyond this is distributed tracing across multi-agent workflows with OpenTelemetry or a similar standard, which captures timing and dependencies and visualizes request flows across agent boundaries.

5. **Measure before investing further in detection.** Instrument dwell time, the interval between an anomaly and a human's awareness of it, and coverage, the fraction of alerts actually investigated. Anthropic says these two metrics are where AI-assisted automation has the greatest leverage, and that they matter most as exploit windows shorten.